**How much does the current Sonnet cost, and what's its ID?**

*I've got an old Sonnet string in a config file and I'm not sure it's the latest.*

The current one is Claude Sonnet 5.6, and its model ID is `claude-sonnet-5-6`. It is priced at $2 per million input tokens and $10 per million output tokens, so a workload of 5 million tokens in and 1 million tokens out costs $20 at those rates. Within the Claude lineup, Claude Sonnet 5.6 is the model for everyday tasks, described as offering the best combination of speed and intelligence. Set the `model` parameter of your Messages API request to `claude-sonnet-5-6` to use it.